Firmographics (descriptive data about a company), industry and a description are three things the Common Room plugin wants to know about the user's own company so that research, call prep and outreach can be tailored. Claude is instructed to get them by looking the company up in Common Room as an Organization. That instruction is step two, labeled "CR lookup", in my-company-context.md, a reference file in the plugin's folder of Anthropic's knowledge-work-plugins GitHub repository.